Fifty events is the most that a Claude Managed Agents session can be seeded with at creation, and the accepted types are `user.message` and `user.define_outcome`. Supplying at least one of them has a direct effect: the `POST /v1/sessions` call also starts the agent loop, which removes the need for a separate send-events request. The parameter that carries these events is `initial_events`, released on July 22, 2026.